**What makes input tax credits possible for Anthropic's corporate customers in Japan**

Corporate customers can claim input tax credits for the Japanese consumption tax (JCT) that Anthropic charges, which is 10% starting April 1, 2026. Individuals paying for personal use have no such option. Claims by corporations are possible because of a step Anthropic has already taken in Japan: it completed registration as a qualified invoice issuing business.